Recoloring an entire page correctly from one override point is possible only if no component hard-codes its own hex color. The HTML pages built by the Claude for Manufacturing plugin are designed that way: each color and each font is declared as a CSS custom property, and components draw on those properties. The plugin's style guide, `shared/artifact-style.md`, calls them design tokens and declares them on `:root`, as in this excerpt:

```css
:root {
  --ink: #1A1D21;          /* primary text, graphite */
  --accent: #1F5C8B;       /* primary accent, drawing blue */
}
```